When a user has asked to join Zoom meetings inside their own app, code that relies on `GET/POST /v2/meetings` has taken the wrong path. A related sign is output consisting of `join_url` links where Zoom Meeting SDK join calls were expected, which marks the implementation as REST-based. Both signs are listed in the wrong-path detector of the Meeting SDK preflight runbook, part of the partner-built Zoom plugin in Anthropic's knowledge-work-plugins repository.